**Q: Puzzling pattern in my Claude agent: past a certain prompt size, almost every ordinary tool result is followed by a cache miss. I use async tools and `clear_tool_uses_20250919` with defaults.**

That pattern matches a known interaction on the Claude Messages API. By default, the `clear_tool_uses_20250919` context edit uses an `input_tokens` trigger. The edit leaves async calls and all their results in place, even after the calls end, so those results can keep the prompt over the trigger.

While the prompt stays over it, each new ordinary (non-async) result can make the edit clear an older result, and each clearing invalidates the prompt cache. Set `clear_at_least` so that the edit clears in larger batches instead of a little on each turn.